**Oops, I hit Ctrl+C in Claude Code and it stopped the agents I had running in the background. I assume those are gone for good?**

Not necessarily; check the footer first. Claude Code 2.1.326 improved the footer shown after Ctrl+C stops background agents, so that it offers this hint:

```
↓ to resume subagent
```

The hint comes with a condition: it is offered while a stopped subagent is listed. As long as one still appears in the list, the footer points you to the down arrow as the way to resume it.